The federal plausibility bands in Anthropic's legal-clinic plugin include three immigration rows, each a rough check on student-entered dates. The asylum one-year filing rule is put at about 1 year from most recent entry (8 USC § 1158(a)(2)(B)), and exceptions exist. An EOIR motion for reconsideration is put at about 30 days after the final order (8 CFR § 1003.23(b)(1)), to be confirmed. A typical EOIR or immigration court response or motion has no universal default and follows the NTA or order: "Read the order; do not assume."